**Code review question: database password on the worker host, tool gated by a policy. Approve?**

*The PR adds a custom SQL tool to our self-hosted Claude Managed Agents (beta) agent. The author argues that the password is safe because the tool has a permission policy.*

Don't approve on that argument. A permission policy determines one thing, which is whether the model's call to the tool runs. It isn't a guard around the tool's code or credentials. Other code on the worker's host can still reach them directly, and that includes any `bash` command the agent runs.

Anthropic can't enforce the policy against code on your host. If the SQL tool needs `always_ask` or `auto`, ask the author to serve it from a process that the sandbox can't reach.